Kwame, an admin at an engineering firm, has been asked to explain how the structural team used Claude last quarter. Reading through months of conversations himself is out of the question, and he isn't sure where to begin.

A smart report in Claude Enterprise, which shows what a team gets done with Claude and what it costs, starts from three choices. Kwame picks a team, a date range, and the products to include. Claude then analyzes a sample of the team's transcripts, rather than every one, and groups the work it finds into workstreams. In his case, Kwame would select the structural team, set the dates to last quarter, and choose which products the report should cover. The workstreams become the units in which he reads the team's activity and spend.